**Q: New to MCP here. I want to ask a server what it supports. What does that message actually look like, and what arguments does it take?**

Send a `server/discover` request. In Model Context Protocol (MCP) version `2026-07-28`, it is a JSON-RPC 2.0 message whose `params` need only the `_meta` object, the per-request metadata that accompanies every MCP request:

```json
{
  "jsonrpc": "2.0",
  "id": 1,
  "method": "server/discover",
  "params": {
    "_meta": {
      "io.modelcontextprotocol/protocolVersion": "2026-07-28",
      "io.modelcontextprotocol/clientInfo": {
        "name": "example-client",
        "version": "1.0.0"
      },
      "io.modelcontextprotocol/clientCapabilities": {
        "elicitation": {}
      }
    }
  }
}
```

The three entries state the protocol version, the client's name and version, and the client's capabilities. Here, `"elicitation": {}` says that the client can gather additional input from the user when the server requests it.